**Q: We're near the end of moving from our old ERP to Arfiti. Is /close-migration in the Claude plugin the step that wraps things up?**

Yes. In the Arfiti plugin, `/close-migration` is the command for finalizing a migration from another ERP (enterprise resource planning) system. The plugin's Claude marketplace listing gives it three jobs. It runs final verification, it presents a summary of the migration, and it advises on next steps for going live with Arfiti. Migration from another system is one of the areas the listing names for the plugin overall, and this command handles its closing stage.